**Showing files before grading sign-off**

Nobody can approve grading whose raw material they have not seen. If eval cases for a Claude-powered app involve a PDF or image as input, or produce a plot, an SVG, an HTML page or another file, the reviewer has to look at those too. In `/claude-api build-eval`, lite report users open them from file paths listed at handover. Users of the full `report.html` viewer see them rendered in the Transcripts tab once the `attachments` slots are filled.